A trade journalist covering banking technology has notes on how one bank checks what its AI produces. Her editor asks the obvious follow-up: what does the bank do about the information going in?

Anthropic's MVB Bank case study covers that side too. MVB Bank's checks on output are a person always in the loop when AI is involved and a confidence threshold that sends weaker results to human review. The team also built protections for input. Joel Hawks, MVB's SVP of AI, Automation, and Data, described them this way: "We take protecting our customers' data very seriously, which is why information is anonymized before it ever reaches the model." So, according to Hawks, anonymization happens first, ahead of any processing by the model. The journalist should attribute the statement to him and describe it as an input safeguard working alongside the output checks on MVB's Claude-based automations.